**Compaction request rejected. The last message I sent was Claude's turn calling a tool, and the result is in the part I'm keeping. Cause?**

That split is the cause. The Claude API rejects a compaction request when its messages end in an `assistant` turn whose tool call has no result yet.

In keep-tail compaction (beta, header `compact-2026-09-04`), you cut the history in two: the older messages get summarized and the recent ones are kept verbatim. The cut has to land where no tool call is left open, with every tool call on the same side as its result.

Two fixes work. Move the cut earlier, so the call and its result are both among the kept turns, or move it later, so both go into the compaction request.